Turning on async tools (beta) in Claude Managed Agents introduces no new event types for a tool call that runs: the call emits the same types as in any other session. The scripts that the agent writes to make those calls stay out of view, since no event shows a script or its output. What does change is the order. Events from the agent's other work can land between a call and its result.